While building a recipe-planning dashboard, an engineer wants customers to return to `http://staging.example.com/#/callback` after approving a Claude connection. In another test he mistypes the return address, and his error handler never fires.

Both problems trace to the redirect URI rules of Claude Platform OAuth (beta). A redirect URI is the registered address where `auth.claude.com` sends the browser after the approval page. Every one must use HTTPS and must not contain a fragment, the part after `#`. The staging address breaks both rules, while `https://staging.example.com/callback` satisfies them. Plain HTTP is allowed only for local-development URIs on `localhost`, `127.0.0.1`, or `[::1]`.

The silent handler is expected behavior. `auth.claude.com` delivers errors to the redirect URI only when the request's `redirect_uri` matches a registered URI. For any other value it doesn't redirect the browser, so the app's callback receives nothing.